**The compatibility list says that my target Claude model reads the old model's thinking. Does "reads" mean it accepts those blocks unconditionally?**

No. Readability only gets a block past the first of two tests. The Claude API's preserved thinking applies a model check, which asks whether the current model reads blocks from the model that produced them, and then a prefix check, which asks whether the conversation ahead of the block is unchanged. A model that reads another model's block runs the prefix check on it too.

Suppose a Claude Sonnet 5.5 conversation has its first user message edited and then moves up to Claude Opus 5.5. The edit still breaks the prefix after the upgrade, as observed on 2026-10-14, when the block was dropped with `prefix_binding_mismatch`. Upgrading does not clear an earlier edit.